**Why would my own summarizer invalidate thinking on Claude Mythos 5.2 when the API's compaction apparently doesn't? Both shrink the context.**

What matters is where the change happens. Preserved thinking, the Claude API check that matches each replayed `thinking` block's `signature` against the conversation, compares the conversation as your client sent it.

With client-side compaction, your code rewrites earlier turns before sending, so the transcript that arrives differs from the one recorded in the signatures. Reasoning after that point is lost (`drop_block`) or the request fails (`error`). The API's own server-side threshold compaction and its context editing leave what you sent unchanged, so they never count as edits. On Claude Mythos 5.2 and the other models with preserved thinking, only the client-side version breaks the match.